**Q: If the camera fails to start in the Zoom plugin's web Video SDK example, it still tries to start audio, doesn't it?**

Yes. The Session Join Pattern in the partner-built Zoom plugin for Claude puts video and audio in separate try/catch blocks, so a video failure is logged and the audio attempt still runs. After joining a web Zoom Video SDK session, the example calls `stream.startVideo()`, attaches the user's own video at `VideoQuality.Video_360P`, appends the returned element to the page, and then calls `stream.startAudio()`.

```javascript
try {
  await stream.startVideo();
  const currentUser = client.getCurrentUserInfo();
  const myVideoElement = await stream.attachVideo(
    currentUser.userId,
    VideoQuality.Video_360P
  );
  document.getElementById('my-video')?.appendChild(myVideoElement);
} catch (error) {
  console.error('Failed to start video:', error);
}

try {
  await stream.startAudio();
} catch (error) {
  console.error('Failed to start audio:', error);
}
```